A backend developer named Tomasz keeps learning about his repository's coding rules only after he opens a pull request, when review comments arrive. He would rather catch those problems earlier and fix review feedback without leaving his terminal.

The Qodo Skills plugin addresses both wishes by bringing what it calls shift-left code review into the development workflow. Shift-left means moving review earlier in the process. The plugin connects Claude Code to the Qodo platform, which gives Tomasz two abilities. First, he can fetch and enforce the coding rules specific to his repository before he commits. Second, he can resolve Qodo PR (pull request) review issues directly from the terminal.

He loads the rules by saying `get qodo rules` before he writes code, and handles review issues by saying `resolve pr` on a branch with an open pull request.